Seven elements must be present on the cover page of a protocol drafted with the clinical-trial-protocol skill from anthropics/healthcare: metadata table, protocol ID, confidentiality statement, sponsor info, title, regulatory IDs and footer. Sections 1-6 have to follow that page, with none left out. Both requirements are items on the checklist Claude goes through before finalizing the output of Step 2, the Protocol Foundation subskill.